**Q: I already write Mermaid a lot. Which diagram types does Goodnotes say it can produce from Mermaid when used with Claude?**

The Goodnotes listing in the Claude marketplace says that Goodnotes generates structured diagrams from Mermaid syntax, and it names three types: flowcharts, mindmaps and timelines. The listing introduces them with the word "including," so they are presented as examples of the structured diagrams it generates. Its tool list has an entry called `generate_mermaid_diagram`. Freeform drawings, icons, logos and artistic designs are described separately in the listing, as vector graphics created from SVG code rather than from Mermaid.